**A one-way cluster change**

Consider a cluster on GKE 1.35 whose operators might still want release 0.16.0 of self-hosted Claude Managed Agents back. That rollback, or one to any earlier release, depends on 1.35, and GKE offers no way back to 1.35 after an upgrade. The decision therefore has to be settled before the cluster goes to 1.36.3-gke.1767000 or a later 1.36 version. That upgrade, which makes GKE serve both Agent Sandbox APIs, is step 1 of the move from `v1alpha1` to `v1beta1`.